A '→' added to the end of link and button text, small data labels in a monospace face, and #0B0B0B or #111 used in place of black turn up in AI-generated designs regardless of subject. So do meta strings like 'A · B · C' joined with middle dots, labels shaped as 'WORD — fragment' with a spaced em dash, and a tracked-out ALL-CAPS eyebrow label over every heading. The frontend-design skill in the GitHub repository anthropics/claude-plugins-official groups these details as one trait and names it "template chrome."